Used to slash commands in chat tools, a QA tester types `/claude write a regression test` on a pull request. A colleague tries `@claude-bot`. Neither comment gets a reply, although the setup works for everyone else.

The Claude Code GitHub Action responds only when a comment contains `@claude` as a complete word, so `/claude` and `@claude-bot` both fail to trigger it. Rewriting the comment as `@claude write a regression test` fixes the problem.

The text Claude listens for is called the trigger phrase. It is set by the optional `trigger_phrase` input, whose default is `@claude`. A team that prefers different wording can change it in the workflow file:

```yaml
- uses: anthropics/claude-code-action@v1
  with:
    anthropic_api_key: ${{ secrets.ANTHROPIC_API_KEY }}
    trigger_phrase: "@helper"
```